**When a Claude Code skill's shell command runs past two minutes**

After two minutes, a shell command that a Claude Code skill injects into its prompt meets one of two outcomes. It may be shifted to the background, in which case Claude still gets the skill, with text identifying the background task and the file where output is accumulating. A command of a kind that is never backgrounded automatically is killed instead, and the whole skill invocation aborts. Commands run by the PowerShell tool get matching timeout, backgrounding and output-ceiling treatment. The limit is the Bash tool's default 2-minute timeout, applied to each `` !`<command>` `` placeholder.